Midway through a long market scan, a user of a used-car pricing app realises she entered the wrong model year. The developer wants to let her call off the run and is searching the SDK for a special cancel method.

For Claude Managed Agents, the stop request travels as a normal event of type `user.interrupt`, through the same call that sends other client events. In the TypeScript SDK:

```ts
await client.beta.sessions.events.send(session.id, {
  events: [{ type: 'user.interrupt' }],
})
```

The halt is not instant. The session keeps running until it reaches a safe boundary and then goes idle, so the app should show "stopping" and keep reading the event stream. The wait ends at `session.status_terminated`, or at `session.status_idle` with a `stop_reason.type` other than `requires_action`. One exception applies: an interrupt sent while the session is paused at its budget is accepted and ignored.